A 403 and a 400 mean different things for a Zoom App's authorization, according to the Zoom plugin for Claude. If the Zoom REST API returns 403, the token has expired and the app needs refresh logic based on `refresh_token`. If the OAuth token exchange returns 400, the redirect URI in the code differs from the one registered in the Zoom Marketplace, and the two must be made identical. A third symptom has no status code: `authorize()` simply does not work. That signals the wrong flow, and the right one pairs `authorize()` with `onAuthorized` and is called In-Client OAuth.